A design lead at a furniture company opens a Claude Design project on Monday and finds last week's layouts replaced by older ones. She asks the IT administrator whether the project was rolled back or merely had its details edited.

The administrator can query the Claude Compliance API, whose `GET /v1/compliance/activities` endpoint lists activities and narrows them by type with `activity_types[]`. A rollback appears as `design_project_version_restored`: the project's working tree was returned to a previously saved version, and that version's files replaced the current ones. A change to the project's metadata is a different type, `design_project_updated`.

```http
GET /v1/compliance/activities?activity_types[]=design_project_version_restored&activity_types[]=design_project_updated
```

The same filter accepts `design_project_created` and `design_project_deleted` for the start and end of a Claude Design project, and `cowork_session_updated` for an update to a Cowork session. It cannot be combined with `exclude_activity_types[]`.